# A pairing session on Claude Managed Agents and Terraform

**Junior engineer:** I want our agents defined in code. Is there a supported tool?

**Senior engineer:** A Terraform provider launched in beta on December 3, 2026. You install it from the Terraform Registry, and the source address is `anthropics/anthropic`.

**Junior:** Does it only handle agents?

**Senior:** It has two groups of resources. For Claude Managed Agents, the launch listed agents, environments, vaults, and skills as examples. For the organization, it listed workspaces, service accounts, Workload Identity Federation issuers, and federation rules.

**Junior:** One team runs on Amazon Bedrock. Can they reuse my whole configuration?

**Senior:** Check it against a shorter list. For Claude Managed Agents on Amazon Bedrock, the provider launched with agents, memory stores, and memories. That service arrived in beta on December 1, 2026. AWS operates it, the bill comes from AWS, and access goes through AWS IAM. Claude Platform on AWS and Claude Models on Google Cloud (Anthropic managed) are separate cases, where many of the provider's resources can be managed.

**Junior:** Our triage agent uses Claude Opus 4.8 with `speed: "fast"`. Should I copy that into the definition?

**Senior:** No. Fast mode was removed for Claude Opus 4.8 on November 30, 2026, so that agent needs an update. To keep the model, send a `model` object that leaves out `speed`.

**Junior:** So I send the bare minimum?

**Senior:** Repeat every setting that you want to keep in that object. The update produces a new agent version, and there is a step after that: to use the new version, make the same changes you would make when a model is retired.